Three choices face a user whose presentation is about to have its figures replaced: go ahead with the plan as displayed, go ahead while skipping the flagged items, or revise the old-to-new mapping first. Claude presents them with `ask_user_question` after laying out every intended change in an easy-to-scan list. This approval step is Phase 3 of deck-refresh, a skill in anthropics/financial-services, which requires it because overwriting values is destructive to a deck that took someone time to make.